**How to fix a mistake in a matter's records with the `litigation-legal` plugin**

The Litigation Counsel Plugin (`litigation-legal`, in the anthropics/claude-for-legal repository) keeps each matter in a folder at `matters/[matter-slug]/`, where the slug is the matter's short name. Humans read and edit in that folder. It contains `matter.md`, for narrative intake, theory and posture, and `history.md`, an append-only event log. A separate ledger, `matters/_log.yaml`, lists the matters. The way to fix an error depends on which file holds it.

**If a past entry in `history.md` is wrong:**

1. Leave the entry as it is. The guidance in `matters/_README.md` is not to edit it.
2. Append a new entry to the same file.
3. In the new entry, reference the earlier one and state the correction.

The guide gives its reason in one sentence: "The record of the correction is as important as the correction itself."

**If a row in `_log.yaml` needs changing:**

1. Note that the ledger is written by three commands, `/matter-intake`, `/matter-update` and `/matter-close`, and that direct edits are also permitted.
2. Make the edit in `_log.yaml`.
3. Reflect the change in the `history.md` of the matter concerned.

Suppose counsel hand-edits the ledger row for the sample matter `employment-smith-2026`. The change should then be reflected in `matters/employment-smith-2026/history.md`. If that new history entry later proves mistaken, it stays in place and a further entry corrects it.